**Q: Our admin controls plugins, and I can't add the Productivity plugin yet. Does that block me from having Claude Cowork build a profile of my writing style?**

It doesn't. The Productivity plugin is an optional step in the "Write in my voice" workflow, where you build a writing profile and save it as a custom skill named `/my-voice`. When an admin manages plugins and this one isn't available yet, skip the step. The starting prompt works without it:

```
Read my sent messages and tell me about my tone and writing style.
```

Claude still needs writing to read, so connect your mail or point it at an exported folder of writing samples.